**Deleting one Slack channel's Claude Tag data**

An admin who wants a single channel's Claude data gone, with Claude still working elsewhere in the Slack workspace, shouldn't uninstall the Claude Tag app, since that deletes the whole workspace's Claude data. The narrower action erases only that channel's published artifacts, routines, memory, and sessions. It's called **Remove this scope**, and it's chosen from the **⋯** menu on the channel's page when the menu lists it. A scope is a channel, a workspace, or the whole organization. Claude can go on replying there through inherited workspace access, so running `/remove @Claude` beforehand is what ends its replies.